The evaluation guide of the mcp-builder skill, in Anthropic's anthropics/skills repository, gives four reasons to review the report after evaluating an MCP server. The report is read to see which questions passed or failed, to read the agent's feedback on the tools, to identify areas for improvement, and to iterate on the MCP server's design. In the guide's example workflow, this is the last step and the report file is `github_eval_report.md`.